**Uploading files from disk with `AsyncAnthropic` in Python**

A birdwatching club's chat bot runs on `asyncio` and uploads members' sighting logs from a folder. Its developer reads each log in a background thread first and then passes the bytes along, unsure whether a plain path is suitable in async code.

The extra step can go. The async client of the Anthropic Python SDK, `AsyncAnthropic`, has the exact same file upload interface as the synchronous `Anthropic` client. Given a `PathLike` instance such as `pathlib.Path`, it reads the file contents asynchronously and does so automatically:

```python
import asyncio
from pathlib import Path
from anthropic import AsyncAnthropic

client = AsyncAnthropic()


async def main() -> None:
    await client.files.upload(file=Path("/path/to/file"))


asyncio.run(main())
```

A `(filename, content, content_type)` tuple or a `BinaryIO` file-like object is also accepted by the async client. The automatic asynchronous read applies when the argument is a `PathLike` instance.